**Q: Quickest way to charge my Claude Code work to a specific project without editing config files?**

Use the `/project` command, available in Claude Code 2.1.345 or later. Sign in with your Claude account on your own computer, then run `/project` with the project's ID or URL:

```
/project PROJECT_ID
```

This sets the project used for Claude Enterprise spend attribution until Claude Code restarts. In the terminal, add `--save` to keep it for that folder.

If your admin set the project with the `attributionProject` setting, you can't change it with `/project`. The command also needs feature-flag fetching, so it doesn't appear when telemetry is turned off.